**Claude context sizes in words**

Context windows on Claude models are measured in tokens, and these rough conversions translate them into text length:

| Tokens | Approximate text |
| :---- | :---- |
| 200k | 150k words |
| 1M, models before the current tokenizer | 750k words |
| 1M, current tokenizer | 555k words, or 2.5M Unicode characters |

The current tokenizer was introduced with Claude Opus 4.7. All three rows are rules of thumb, and the 1M figure differs according to which tokenizer a model uses.